Blockworks is the name of both a plugin in the Claude plugin marketplace and one of the four components inside it. That component is the plugin's connector, and the address it connects to is `mcp.blockworks.com`. It appears first under "What's included" in the plugin's listing, ahead of `crypto-research`, `/research` and `crypto-analyst`. The plugin as a whole offers crypto research and market data from Blockworks.